`~/.claude/feedback-bundles/` is the directory where the Claude Code VS Code extension stores problem reports that it can't send. When you submit a report on a third-party provider or without Anthropic credentials, Claude Code writes it there as a local archive. Text matching known API key and token patterns is redacted in the saved archive. Writing the report to your computer in this way needs Claude Code v2.1.284 or later.